Building a tool-using application on the Claude API by hand involves parsing Claude's `tool_use` blocks, formatting `tool_result` responses, and reporting errors with `is_error`. Developers who prefer to have the agentic loop, error wrapping, and type safety managed automatically can turn to an abstraction that the SDK provides, the tool runner.